**New to MCP governance here. If I want an official extension rather than a core protocol change, what kind of proposal do I file?**

File an Extensions Track SEP, a type introduced by SEP-2133, the Model Context Protocol proposal created 2025-01-21 (status Final). You submit it in the main MCP repository, `https://github.com/modelcontextprotocol/modelcontextprotocol/`, following the standard SEP guidelines.

Review and acceptance work the same way as for a Standards Track SEP. The different type makes clear that you are proposing an extension and not an addition to the core protocol. Your SEP must identify the Working Group and the Extension Maintainers who will be responsible for the extension, and SEP-2148 covers how maintainers are appointed. For changes after SEP-2133 was finalized, the current specification is authoritative.